With Zoom for Claude, a connector on the Claude marketplace, users can ask questions to find a specific point in a recorded Zoom meeting. The listing says users can "quickly locate the exact moment a topic was discussed in a meeting recording." The user supplies a question about the topic, and the connector is meant to help pinpoint where in the recording that discussion took place.